Dropping every incoming iMessage except the ones a user sends to themselves is possible with a single policy value in the iMessage channel plugin for Claude Code. Texts to oneself, known as self-chat, are the lone exception because self-chat always bypasses the plugin's access gate. The direct-message policy that behaves this way is named `disabled`.